**I figured Anthropic's read access to our Enterprise Frontier Safeguards bucket meant it could list and fetch everything in there. Is the read role really scoped?**

It is limited by prefix. The read role's policy, `anthropic-read`, in Claude Platform's Enterprise Frontier Safeguards (EFS) Terraform setup file covers six prefixes of retained data: `slab/`, `media/`, `slab-manifest/`, and the copy of each under `safeguards-data/`.

On objects there, it allows `s3:GetObject` and `s3:GetObjectVersion`. It allows `s3:ListBucket` and `s3:ListBucketVersions` on the bucket, restricted to those prefixes by an `s3:prefix` condition. On the bucket's KMS key it allows `kms:Decrypt`, and only through S3 (`kms:ViaService`). The policy has no write or delete grant, and its prefixes don't include `transcripts/` or the review folders.